A Claude API call that takes 2 minutes to complete has already used 2 of its prompt cache's 5 minutes, since the lifetime counts from the request's start. A refresh is then due within 2 more minutes, at the 4-minute mark, with another every 4 minutes until a real turn comes in or the session closes. Should the cache expire first, whichever request follows pays the cache write price to re-write the prefix. These scheduled refreshes are keep-alive requests, and they get no exemption from that charge.